The option `-v $(pwd)/computer_use_demo:/home/computeruse/computer_use_demo/` appears in the development `docker run` command of the Anthropic Computer Use Demo, part of the anthropics/claude-quickstarts repository. It mounts the local Python module, the `computer_use_demo` folder in the current working directory, at `/home/computeruse/computer_use_demo/` inside the container. With this mount in place, a developer can edit the files from the host machine.

```bash
-v $(pwd)/computer_use_demo:/home/computeruse/computer_use_demo/ `# mount local python module for development` \
```